Because his catalog file sits in the `.claude-plugin/` folder, Oleksandr, a game studio's tools programmer, wrote a plugin's location as a path that climbs up one level. He is also unsure whether the names he invented are allowed.

Running `claude plugin validate ./my-marketplace` answers both doubts for a Claude Code plugin marketplace. The command reports a marketplace name or plugin name that breaks the naming rules, and it reports any relative `source` in `marketplace.json` that contains `..`. The `source` field tells Claude Code where to fetch a plugin. For his entry, the message begins `Path contains "..": ./../plugins/my-first-plugin`.

Relative paths start at the marketplace root, which is the directory that contains `.claude-plugin/`, so there is nothing to climb out of. His corrected entry uses:

```json
"source": "./plugins/my-first-plugin"
```